Claude Cowork can only read and write files in folders you have connected, which matters when output seems to be missing. If files from a Cowork task aren't appearing where you expected, make two checks. First, confirm that you granted Claude the appropriate file access permissions. Second, review the output location that Claude specified when it completed the task.